A wedding planner sorts her notes on a Mac by client and labels them by vendor type. She asks whether an AI assistant could see those groupings and add labels for her.

Her notes live in the Drafts app, which has workspaces and tags. The Drafts plugin in the Claude marketplace, a Model Context Protocol (MCP) server that connects AI assistants to Drafts on macOS through AppleScript, lists three tools for each.

For workspaces:

- `drafts_list_workspaces`
- `drafts_get_current_workspace`
- `drafts_get_workspace_drafts`

For tags:

- `drafts_list_tags`
- `drafts_get_tag`
- `drafts_add_tags`

Going by the names, the workspace tools address her question about seeing groupings, and `drafts_add_tags` is the one that matches her wish to label notes. To try them, she can select "Add to Claude" on the plugin's listing.